`BetaSkill` changes meaning in the Claude SDK releases that dropped the `skills-2025-10-02` header, such as Python 1.2.0 and TypeScript 0.122.0. In earlier releases it is the beta Messages type for a Skill reference in a container. In the newer ones it names the Skill resource, the counterpart of the non-beta `Skill`. The container reference is renamed `BetaContainerSkill`, the counterpart of `ContainerSkill`, and keeps the fields `type`, `skill_id`, and `version`.